**Why early MCP SDK testing began with servers**

Servers far outnumbered clients in the Model Context Protocol (MCP) ecosystem, and most developers working with an MCP SDK were building servers. That is why server features came first when MCP needed some automated check of SDK feature completeness and could not wait for the comprehensive conformance testing proposal still under development. The stopgap was named simplified conformance tests, and it was described in SEP-1730, the SDKs Tiering System proposal created on 2025-10-29.